**Q: I put a gateway address and a custom subagent model id in my own settings, but Claude Desktop's Code tab ignores the model. Is this a bug?**

Check whether the id starts with `claude`. Claude Code 2.1.332 (November 25, 2026) changed Claude Desktop's Code tab, when it runs on Anthropic's API, to ignore model ids that don't start with `claude` if they sit in your own settings beside a gateway address. Four kinds of model id are covered: default, side-request, alias and subagent. If your subagent id begins with anything else, ignoring it is the intended behavior under those conditions.